**Worked example: federating a hosted CI service with the Claude API through Terraform**

A team runs jobs on a hosted CI service other than GitHub Actions or GitLab.com. It wants those jobs to act as a Claude API service account through Workload Identity Federation, with the issuer (the token signer) and the rule (the acceptance conditions) defined in the Anthropic Terraform provider.

First comes the issuer. The team leaves `jwks` unset so that signing keys are found through OIDC discovery. Inline keys would stay unchanged until someone altered the Terraform configuration.

Next is the match. The service's issuer signs tokens for many customers, so the rule has to name the team's own organization, project or repository on that platform; without that, any customer's token would pass. The API rejects unpinned rules for some shared issuers, such as GitHub Actions and GitLab.com, but the team can't assume the same protection here. It matches `claims` for the repository, the owner, the branch or environment, and the event that started the run. Where a claim holds an ID, that claim is chosen over a name, because renamed or deleted names can be reused.

Suppose the service writes subjects in one fixed format. A `subject_prefix` is then usable, naming the project and branch. It needs a trailing `*` to match as a prefix; lacking one, it must be identical to the full subject.

Finally, `issuer_id` and `target.service_account.service_account_id` are written as resource references, such as `anthropic_service_account.ci.id`. Teardown then removes the rule first, which matters because the API won't archive an issuer or service account that an unarchived rule still uses.